A backend developer at a small company has read plenty of documentation about AI coding tools, but she wants to hear from people who have put them to work in a real business. She has an hour free on a Friday and no live event to attend.

An on-demand webinar on claude.com fits that request. Its title is "Building with MCP and Claude Code: Sentry's 0 to 1 Story", and MCP stands for Model Context Protocol. Three people speak in it: David Cramer, CPO and Co-founder of Sentry; Jeremy Hadfield, from Applied AI at Anthropic; and Ilana Nathans, from Anthropic's GTM team. Together they share real-world implementation stories about MCP and Claude Code, along with practical strategies. Because the session is on demand, she can watch it when her schedule allows, and she hears from a customer company as well as from Anthropic.